**Claude Code shows more tool activity than I want to read. Is there a pared-down view with just my request, a quick summary, and the answer?**

That is the focus view, added in Claude Code 2.1.97 on April 8, 2026. It was introduced as a toggle on `Ctrl+O` in `NO_FLICKER` mode, so that mode is the condition under which the release described it. The focus view shows three things: your prompt, a one-line summary of tool activity that includes diffstats (change statistics) for edits, and the final response.